**Can I pick the encryption key while creating the workspace?**

*Our AWS KMS key for Claude only allows listed workspaces. I'm spinning up a new workspace for a staging team and planned to choose the key at creation time, then update the policy afterward.*

Reverse those steps. When a customer-managed encryption key (CMEK) in AWS KMS is limited to specific workspaces, a workspace's compartment ID has to be in the key policy before the key is attached to that workspace. The compartment ID is the value the policy uses to name an allowed workspace. For your staging workspace, that means:

1. Create the workspace without the key.
2. Copy its compartment ID and add it to the key policy.
3. Attach the key to the workspace.

An existing workspace follows the same rule: policy first, attachment second.